Omar is mapping a bedding store's database and notices that a parent product and one of its sizes can carry the same number. He also wonders whether shoppers can search for king-size items.

In Claude Commerce Agents, Anthropic's anthropics/commerce-agents repository, a family is a record with options and a variant is one of its purchasable versions. No separate variant-id field exists: a variant's id goes wherever a product or listing id goes. Family and variant ids share one namespace, so when a parent's platform id can equal a child's, Omar should prefix the family id in his backend. Search matches option values as well as attributes, which means a filter like size = king works. It returns families, with one exception: a backend that has already resolved every option from the query may return the variant.